**The `ce-plugins-2026-09-01` beta header**

`anthropic-beta: ce-plugins-2026-09-01` is a header that List Plugin Installation Settings (`GET /v1/organizations/plugins/{plugin_id}/installation_settings`) accepts but does not require. The endpoint belongs to the Claude API's Plugins API, available to Claude Enterprise organizations only. Leaving the beta header off has one condition: the request must then send the `anthropic-version` header.